To collect the answers from a batch of asynchronously processed Claude API requests into a dictionary, filter each message's content blocks for type `"text"` and keep the first match, with `""` as the default. This applies to results of type `"succeeded"`. For those, the Anthropic Python SDK's Message Batches API support places the message under `result.result.message`. Below, `batch_id` is the batch's `id`.

```python
import anthropic

client = anthropic.Anthropic()

answers = {}
for result in client.messages.batches.results(batch_id):
    if result.result.type == "succeeded":
        msg = result.result.message
        answers[result.custom_id] = next((b.text for b in msg.content if b.type == "text"), "")
```